**I'm about to delete a self-hosted environment that we use for Claude Code cloud sessions. I expect its routines to keep trying to run and failing until I turn them off. Do I need to do that by hand?**

You don't. Leaving those runs to fail was the earlier behavior. The Claude Code 2.1.299 release (October 14, 2026) changed cloud sessions so that deleting a self-hosted environment turns off its routines right away.

Each routine that gets turned off shows the reason, so anyone looking at it later can see why it stopped. Because this takes effect immediately, check which routines belong to the environment before you delete it.